**Safety Cases API: 404 on some message reads**

A 404 error that affects only some message reads (Safety Cases API requests to read a flagged message) can be temporary. Check the request against the limits on message reads, then try again later. If the message still can't be read, investigate it another way. Two causes of a lasting 404 apply on every platform: the message has expired or is no longer flagged, or none of your Safety Cases lists it.